**Giving Claude Code a lasting API key on Windows**

Windows users who want Claude Code to use an API key beyond a single terminal session create a user variable for it. The path runs from System Properties to Advanced to Environment Variables, where the "New" button under "User variables" adds an entry. The key goes in the value field, and after clicking OK the terminal needs a restart. Usage is then billed to that key at API pay-as-you-go rates, even for someone logged in with a subscription. The name to give the entry is `ANTHROPIC_API_KEY`.